`resp.StopReason` is the field that a Go program checks to find out whether the Claude API refused a request. If it equals `anthropic.StopReasonRefusal`, the Claude Go SDK response includes a structured `StopDetails` value with two fields to read, `Category` and `Explanation`.

```go
if resp.StopReason == anthropic.StopReasonRefusal {
    fmt.Println("Category:", resp.StopDetails.Category)
    fmt.Println("Explanation:", resp.StopDetails.Explanation)
}
```

The comparison comes first because a refusal is the case in which `StopDetails` accompanies the response.